**Q: My habit is to paste in task one and go. Any reason to do setup with Claude before a multi-task project?**

The Claude Academy course "AI Fluency: Framework Foundations" advises a preparation step. Start a conversation with Claude and explain the project you will work on together. Before executing any task, plan your approach to Description, the skill of telling Claude what you need, through three questions:

- **Product Description:** What outputs do you need for each task, and in what format, style, length and level of detail?
- **Process Description:** How should Claude approach each task, and should it follow particular methods, frameworks or steps?
- **Performance Description:** What collaborative behavior do you want from Claude?

Discuss these with Claude instead of answering them privately. The purpose of that discussion is to establish clear expectations for the collaboration.